All Dmitri wanted was a tidier label. He administers CI for a robotics lab and is renaming an older entry that lets GitLab jobs obtain Anthropic tokens, yet a request containing only the new name isn't enough.

The entry is a federation rule, edited through the Claude API's Update Federation Rule endpoint, `POST /v1/organizations/federation_rules/{federation_rule_id}`. Rules on well-known shared issuers (GitHub Actions, GitLab, Buildkite, Terraform Cloud, Google) must constrain tenant identity, and the requirement is re-checked on every update. Dmitri's stored `match` doesn't constrain it yet, so any update, even a rename or a description change, must also supply a conforming `match` in the same request.

He sends `name` and `match` together. The new `match` uses an identity-bearing claim, a tenant-pinning subject prefix, or a CEL condition referencing one of those identity claims, and it replaces the old object entirely.